Not every system message has to be in place when a Claude API conversation begins. On models that accept it, one can be appended partway through. Before doing so, check model support, the effect on the prompt cache, and whether the turn-scoped variant, which has a beta header of its own, is the one wanted. Claude Platform calls this feature mid-conversation system messages and documents it at `https://platform.claude.com/docs/en/build-with-claude/mid-conversation-system-messages.md`.